**Converting dollars into a session cap**

Multiply the dollar figure by 100 and send the result as a string of digits. A $5 ceiling becomes `"500"`, a $25.00 ceiling becomes `"2500"`, and $10 becomes `"1000"`. Claude Managed Agents (beta, `managed-agents-2026-04-01` header) treats the number as a hard limit on a session's spend at list prices, and accepts no currency other than `USD`. The value goes in `max_list_cost.amount`, inside the `budget` field of CreateSession.

```json
"budget": {
  "type": "limit",
  "max_list_cost": { "amount": "1000", "currency": "USD" }
}
```